**Our chat backend forwards Claude's streamed text to a browser, and we time each forward with a span. In the trace viewer they sit beside the SDK's span. Can I get them into one group?**

Yes, with a wrapper span. What you see is how Anthropic SDK tracing works: a span started while you read a stream is a sibling of the SDK's `anthropic.messages.create` span and does not become its child.

Start a span of your own before making the streaming call, and keep it open until the read loop is done. Both the SDK's request span and your forwarding spans then fall under that one parent. The wrapper has to cover both parts, the call and the loop, for the grouping to work.